**Q: Don't people need to sign up for Claude before they can open the chat artifact I published? Half my audience won't bother.**

They don't need to. A published chat artifact is a legacy artifact, made in a Claude chat and made public with the "Publish" button on a Free, Pro, Max, or Ultra plan. Anyone who has its link can view it and use it with no Claude account.

The one exception is features inside the artifact that use Claude. Visitors without an account are asked to sign up only for those. If your artifact has no such features, your audience can use it straight from the link.